Streaming in the Claude API changes how a reply comes back. As soon as the request arrives, Claude sends an initial response that says it has received the request and is beginning to generate text. A series of events follows, and each event holds a small piece of the overall response. The initial response and the events after it do not come from separate calls: all of the events belong to a single request to Claude.